**Q: What's `recommendedCategories` for in the `.mcp.json` of Anthropic's Finance & Accounting plugin?**

That field lists the types of integrations that enhance the capabilities of the plugin, which Anthropic hosts in anthropics/knowledge-work-plugins. There are seven:

- `erp-accounting`: an ERP or accounting system for general ledger, subledger and journal entry data
- `data-warehouse`: financial queries and historical data
- `spreadsheets`: workpaper generation
- `analytics-bi`: BI tools for dashboards and KPI data
- `documents`: document storage for policies, memos and support
- `email`: sending reports and requesting approvals
- `chat`: team communication for close status updates and questions

The MCP (Model Context Protocol) servers themselves go elsewhere in the same file, in the `mcpServers` section.